# Configuration review: allowing internal hosts in a Google credentials file

An administrator runs Claude Desktop 18.57950.2 on 3P with Google Cloud's Agent Platform (formerly Vertex AI). That version and later ones check credentials files, and this organization's file is refused. Its `token_url` uses `token.example.com` on port 443, its `service_account_impersonation_url` uses `iam.example.com` on port 8443, and its `credential_source.url` uses the identity provider `idp.example.com`.

The proposed entry for the `env` of the Claude Code managed settings on the device:

```json
"CLAUDE_CODE_GOOGLE_CREDENTIAL_HOSTS": "token.example.com iam.example.com idp.example.com"
```

**Review comments**

1. The variable and its location are right. `CLAUDE_CODE_GOOGLE_CREDENTIAL_HOSTS` is where an organization's own hosts from `token_url` or `service_account_impersonation_url` get listed.
2. Hosts are separated by commas, not spaces.
3. Port 8443 isn't 443, so that host needs the `host:port` form.
4. Drop `idp.example.com`. The address in `credential_source.url` is allowed to be your identity provider's.
5. Should the file ever use a `universe_domain` other than `googleapis.com`, add `sts.` followed by that domain. For `example.net`, the entry would be `sts.example.net`.

Corrected entry:

```json
"CLAUDE_CODE_GOOGLE_CREDENTIAL_HOSTS": "token.example.com,iam.example.com:8443"
```

**Before rollout:** new managed settings can displace Claude Desktop's policy, and that includes the sandbox. Apply the change by following the "Add a key to Claude Code managed settings" procedure.

**Scope:** devices whose files were written by Google's own tools need no entry, because Claude accepts those files. Neither do macOS and Linux devices where only root can change the file and only root can write its folders, as Claude doesn't check such a file.